**Moving the proxy's CA and TLS files into the cluster**

The files that the CA script writes to its `DEST` folder go into Kubernetes only after you've verified that no other workload or account, beyond the cluster's controllers and administrators, can read the proxy's secrets or change the proxy. Afterward, `tls.key` and `interception-ca.pem` are removed locally while the `.crt` files stay. For the self-hosted Agent Proxy of Claude Code (public beta), these commands, with your cluster's context filled in, create the two Secrets, `agent-proxy-ca` and `agent-proxy-tls`:

```bash
kubectl --context '<context>' -n agent-proxy create secret generic agent-proxy-ca --from-file=interception-ca.pem
kubectl --context '<context>' -n agent-proxy create secret generic agent-proxy-tls --from-file=tls.crt --from-file=tls.key
```